**Q: Monta plugin for Claude: which host does it connect to?**

It connects to `partner-api-mcp.monta.app`. The Monta plugin's listing in the Claude marketplace shows one connector among its contents, named Monta API, and gives that address as its destination. The plugin's purpose is to link Claude with Monta's hosted MCP server so that Claude can operate EV charging infrastructure through the Monta API, for example by listing charge points or inspecting charges. Using the plugin requires Monta API credentials, a Client ID and a Client Secret created in Monta Hub.